Authenticating a curl request that approves a spend limit increase in the Claude API is done, in Anthropic's example, with a bearer token: `Authorization: Bearer $ANTHROPIC_API_KEY`. Alongside it go `Content-Type: application/json` for the JSON body and `anthropic-version: 2026-10-21`, a header that the endpoint marks as optional. These three headers accompany the sample call to `POST /v1/organizations/spend_limit_increase_requests/{spend_limit_increase_request_id}/approve`, the beta Approve Spend Limit Increase Request endpoint.